AI-powered policy interpretation is one of the capabilities Claude powers in Brex's spend management platform. Finance teams upload their policy documents directly into the system, and the AI interprets them. Anthropic's case study on Brex says this eliminates the need to translate policies into technical rules or decision trees, replacing complex rule configurations.